`STATUS_INVALID_MEDIA_TRANSCRIPT_SROUCE_LANGUAGE` is Zoom RTMS status code 43 and means an invalid transcript source language. The spelling "SROUCE" is how the name appears in the RTMS data-types reference of the partner-built Zoom plugin for Claude. Just before it in `RTMS_STATUS_CODE` come 40 `STATUS_INVALID_RTMS_SESSION_ID`, 41 `STATUS_INVALID_CLIENT_READY_ACK` and 42 `STATUS_INVALID_EVENT_SUBSCRIBE`, the last of which reports an invalid event subscription payload.